**I assumed tagging by request ID was only for MCP subscriptions. How does a progress update get matched to my call?**

The pattern is wider than subscriptions. In SEP-2575, the Model Context Protocol proposal created 2025-06-18, notifications on a `subscriptions/listen` subscription carry the request ID of the listen request so the client can associate them with it. The same correlation approach covers other server-to-client notifications that belong to one particular request. `notifications/progress` is the example given: it uses the ID of the originating request, meaning the call whose progress is being reported. Because SEP-2575 is kept as a historical record of the design as accepted, check the current MCP specification for the authoritative requirements.